A document measured at 20,000 tokens on Claude Sonnet 4.6 would land near 26,000 on Claude 4.7 and later models or on Claude Mythos Preview (`claude-mythos-preview`). Their newer tokenizer yields about 30 percent more tokens from identical text than earlier models. Multiplying by 1.3 gives only a rough guess, since the language and the type of content also shift the result. The way to measure a request on the Claude API is Token counting, run with the specific model's ID.